Report-builder, one of the skills in Anthropic's Small Business plugin, allows a single confirmation round before a report is built. Claude shows the resolved spec, meaning the report's metrics, grouping, comparison, period and cadence, in a compact block and asks the owner to confirm it once. The skill says not to walk through the spec field by field. If the owner corrects something, Claude applies the change and proceeds without asking for confirmation a second time.